**My Azure Key Vault key says Connected in the Claude Console. Is setup done, or is there another step?**

One step is left on Claude Platform: attaching the customer-managed encryption key (CMEK) to a workspace. Attaching is permanent, so pick the workspace carefully.

1. Select the workspace from the dropdown menu at the top of the Data retention page.
2. Under **Encryption key**, choose the key and click **Save**.
3. Tick the checkbox confirming that you have read the CMEK documentation, then click **Confirm**.

The Console responds with **Workspace settings updated.** Once the key takes effect, your cloud provider's audit log shows Anthropic's calls to it. In Azure, that trail depends on the vault having a diagnostic setting for the `AuditEvent` log category.